Users of the Claude Office add-in can switch to "Skip all permissions" through the "Dangerously always allow" button on approval cards. An admin takes that button away by adding `permission_mode.dangerously_always_allow` to `disabled_features`. Where users already in "Skip all permissions" end up depends on the rest of the list: they go to "Accept all edits" normally, and to "Ask before edits" when the list also contains `permission_mode.accept_all_edits`, as in this example:

```bash
disabled_features='permission_mode.dangerously_always_allow,permission_mode.accept_all_edits'
```